**Our team keeps spinning up new Slack channels with similar names. Do we have to give Claude Tag access to each one by hand?**

Not if you use a channel rule. A channel rule is a bundle (a group of access items, such as credentials) that an Owner applies to a channel name pattern. It reaches every channel whose name matches, either in all of Slack or in one workspace. That includes channels created later and channels renamed later so that they match. The same behavior deserves attention when you choose the pattern, because a channel that is given a matching name in the future will receive the bundle's access too.